Only 2% of Japanese manga receives an official translation, even as anime's rising popularity pushes demand upward. Translating manga is hard and slow because a work brings together cultural context, visuals, text and specialized expressions. This account of a massive industry bottleneck comes from Anthropic's case study of Orange, a startup that uses Claude to deliver English-translated digital manga.